Three setups keep a Claude Enterprise organization from using the feature that reports on its Claude usage: customer-managed encryption keys (CMEK), a HIPAA configuration, and a hybrid deployment. Zero data retention creates another gap, since an Enterprise organization using it can't get this reporting for Claude Code. The feature in question is smart reports, which requires a Claude Enterprise plan to begin with.